An insurance claims agent has one handler for `estimate_repair_cost`, and the handler defers any estimate that looks slow. Sometimes Claude asks for an estimate itself, and sometimes a script that Claude wrote asks for one. The developer needs to tell the two apart before deciding whether to defer.

The `caller` field of the `tool_use` block settles it. On the Claude Messages API, a block whose `caller` names code execution came from Claude's code, through programmatic tool calling. Async tools, where the application first answers with `status: "running"` and supplies the outcome later, don't apply to that call. It needs a final result, and the code waits about 4 minutes for it.

The handler should therefore read `caller` first. It can give a direct call a running result, provided the wait tool is declared in `tools`. For a call from code, it returns a final `tool_result` within those 4 minutes.